The Post-hoc Analyzer agent in the skill-creator plugin gives each transcript from a blind comparison, winner and loser alike, an instruction-following score from 1 to 10 and notes specific issues. It evaluates whether the agent in the transcript followed the skill's explicit instructions and used the tools and scripts the skill provided. It also checks for missed opportunities to leverage skill content and for unnecessary steps the agent added that were not in the skill.